While planning a new Cowork plugin for her recruiting team, Lena sees older plugins with one Markdown file per slash action and newer ones with a folder per ability. She asks which layout to copy. The create-cowork-plugin skill in Anthropic's knowledge-work-plugins repository labels the first kind, plugin commands in `commands/`, as legacy. It prefers `skills/*/SKILL.md` for new plugins. The reason it gives is that the Cowork UI now presents commands and skills as a single "Skills" concept.

The `commands/` format still works. The skill says to use it only when an author specifically needs the single-file format with `$ARGUMENTS`/`$1` substitution and inline bash execution. Lena's interview-prep workflow needs neither, so she writes it as a skill, with a `SKILL.md` file in its own folder under `skills/`.